A maintainer reviews a proposal for Anthropic's Rust SDK that adds two switches which can contradict each other, plus an environment variable that wins over both. The options rules in the anthropic-sdk-rust CLAUDE.md give him a checklist.

There is one way to do each thing, so no new option may duplicate an existing one. When two settings can contradict each other, the author should look for one setting with more values that removes that state. An on/off option accepts both values, so a caller can turn a client-level setting off for one request. The environment never overrides a value the caller set on purpose, unless the caller asks it to. The doc comment of an option with a default says what the default is. Finally, an option name can't change after release, so it gets reviewed before the helper, the hand-written public code it belongs to, ships.